Session transcripts remain stored until you remove them, since a session in Claude Managed Agents is a stateful resource. Zero data retention (ZDR) accordingly does not apply, with one exception: self-hosted Managed Agents under Legacy ZDR. These terms cover giving files to an agent, which is offered in beta on Claude Models on Google Cloud (Anthropic managed), Claude Platform on AWS, Amazon Bedrock and the Claude API. The beta header that goes with the feature is `managed-agents-2026-04-01`.